**Adding async results to a loop that always sets an error flag**

A tool loop that writes an error flag on every result, true or false, needs a change before it marks slow custom tool calls as running. The Claude API permits at most one of the fields `is_error` and `status` in any `tool_result` block, so `is_error: false` next to `status: "running"` breaks the rule. Code that sets `status` must leave `is_error` out entirely, as in this running result:

```json
{
  "type": "tool_result",
  "tool_use_id": "toolu_01",
  "content": "Started job 12. The tests are still running.",
  "status": "running"
}
```